# Building an Undo command for a TypeScript writing assistant

A writing assistant streams Claude's drafts through a message thread, the beta Messages API feature (`message-threads-2026-08-12`) in which the server briefly holds the conversation and each turn uploads only what is new. The TypeScript SDK's thread helper tracks the state. Users want an Undo command that discards the last exchange.

**Step 1: finish each turn cleanly.** After `thread.stream(...)`, the completed response comes from the stream object, through `stream.finalMessage()`. Python uses `stream.get_final_message()` for this, and Ruby uses `stream.accumulated_message`.

**Step 2: find the cut point.** `thread.messages` returns the full conversation, which shows where the last exchange begins. For a debug panel, `thread.previousMessageId` shows the response `id` that the next turn continues from (Python spells it `thread.previous_message_id`).

**Step 3: take the params and trim them.** `thread.params` holds the helper's fields together with the whole conversation. Shorten `messages` so that the unwanted turns are gone.

**Step 4: start over from the trimmed params.** Pass them to the method that creates a helper, and replace the old helper with the new one.

**Step 5: supply the request options again.** In TypeScript the params omit them, as they do in every SDK except Ruby. If this step is skipped, the new helper runs without the options that the old one had.

A tempting shortcut is `thread.fork()`, which does copy the request options. It cannot implement Undo, though. A fork always takes the entire conversation, including the exchange that the user wants removed. In other languages the params are `thread.Params` (C#, Go), `thread.params()` (Java) and `$thread->params()` (PHP).